# How to prepare Windows PCs for Claude Desktop v3.6556.1 in a third-party deployment

1. **Check the Windows build.** Claude Desktop v3.1623.0 (2026-10-20) raised the minimum to Windows 10 version 2004 (build 19041). A PC on an older Windows stays on the Claude version it already has. That change left the Microsoft Store version as it was.

2. **Export the firewall allowlist again.** In v3.6556.1 (2026-10-22) the Setup window's allowlist gained `hcaptcha.com` and `*.hcaptcha.com`, which serve sign-ins on Claude Console, the admin console and Claude.ai import. It also began listing the hosts of MCP servers and plugin marketplaces that a bootstrap server or the admin console delivers.

3. **Account for the update host.** The same release sent update checks to `releases.claude.com` when `bootstrapUrl` is on `config.claude.com` and `bootstrapEnabled` is not off. Leaving `updateViaUpdatesHost` off does not prevent this.

4. **Decide how installed updates take effect.** On devices with `disableAutoUpdates` set, v3.6556.1 added a "Relaunch to update" notice that appears when a newer version is installed while the app is open; on Windows it covers MSIX installs, and it also appears on macOS and Linux. To force the restart, set `installedUpdateEnforcementEnabled` to `true` and give `installedUpdateEnforcementHours` a value from 1 to 72. Left unset, the wait is 72 hours, and the restart then happens once the app is idle. Tell people that on Windows (MSIX) Claude may stay closed until they reopen it.

5. **Pick the SSH client, if you set one.** The beta key `sshClientPath` was changed in v3.6556.1 to accept, on Windows, the `ssh.exe` from Git for Windows or another OpenSSH of version 8.5 or newer located under Program Files. The key must come from device management or from the bootstrap server that device management names, and that same place must set `sshTransport` to `system-openssh`.